**How do I enable file uploads on Docker Compose without a cloud bucket?**

*Single box, self-hosted Claude Managed Agents on Compose. Can files just live locally? And I tear down with `docker compose down -v` a lot.*

Local storage works. The Files API (in preview on self-hosted servers) can use a directory as its file store. Confirm that the host has 1 GiB of memory to spare, then add this to `compose.config.yaml`:

```yaml
files:
  store: {backend: directory, directory: {path: /srv/files}}
```

Files are then kept in the stack's `files` volume. Applying the setting involves stopping clients, waiting for sandboxes to go idle, and restarting the server and the sandbox service.

Your teardown habit is a hazard: `docker compose down -v` deletes the `files` volume along with every file in it.